Queued IDs for local sessions (sessions on users' machines) should survive one particular Claude Compliance API 404. While the local session endpoints are unavailable to the parent organization, a state that may pass, all calls to them fail alike whichever ID is sent, and listing fails too. The message marking this case is `Local sessions are not available.`